An insurance quoting bot was prototyped against the Claude API, where an HTTP header switched on the ability to ease off during routine follow-ups. Production calls Claude Opus 5.5 through the Amazon Bedrock InvokeModel API (`bedrock-runtime`), and the developer is unsure where that header belongs now.

The feature is per-message effort, a beta that changes the effort level through an empty system message. With InvokeModel, the beta value moves out of the header and into the `anthropic_beta` array of the request body:

```json
"anthropic_beta": ["mid-conversation-output-config-2026-07-01"]
```

The entry in `messages` keeps its usual form, `{"role": "system", "content": [], "output_config": {"effort": "low"}}`. On `bedrock-runtime`, the supported models are Claude Fable 5.2, Claude Mythos 5.2, Claude Fable 5.1, Claude Opus 5.6, Claude Opus 5.5 and Claude Sonnet 5.6.